**Q: When did Claude get that shared whiteboard feature, and is it fully released?**

Claude Whiteboards was announced in Anthropic's Claude changelog on November 10, 2026, under the headline "Claude Whiteboards is now available in beta." The release on that date was a beta, and the changelog entry carries the Beta label. The entry describes Claude Whiteboards as a way to brainstorm with your team and Claude on one shared board, and then to turn that board into a doc or a deck or take it into another tool.